# Migration note: from a managed cluster to a cluster you run yourself

Suppose a service that calls the Claude API through Workload Identity Federation is leaving GKE for a self-managed Kubernetes cluster. In this scheme the workload exchanges a JWT from its identity provider (IdP) for a short-lived Anthropic token, and Anthropic verifies the signature with the issuer's public keys, called the JWKS.

**Before the move.** The issuer used `discovery`, the default value of `jwks.type`. That mode needs a standard OIDC discovery document on the public internet, which most managed providers (EKS, GKE, Cloud Run, GitHub Actions, Entra ID) serve. Managed providers also typically publish new signing keys ahead of use without any work from you.

**After the move.** Pick the mode from what Anthropic can reach, and send only that type's companion fields, since they are mutually exclusive.

| What the new cluster exposes | `jwks.type` |
| --- | --- |
| A public discovery document | `discovery` |
| Only a public JWKS URL | `explicit_url` |
| Nothing (air-gapped, or a cluster-internal issuer URL) | `inline` |

`inline` is also the choice for explicit control over key rotation. Its shape is:

```json
{ "type": "inline", "keys": [...] }
```

Fill `keys` with the array of JWK objects taken from the JWKS document, not the wrapper object around that array.

**Duties you inherit.** Inline keys have no automatic refresh. When the cluster rotates its signing keys, all exchanges fail signature verification until you update the issuer configuration with the new JWKS.

If Anthropic fetches the keys instead, confirm that your rotation policy publishes a new key in the JWKS at least 15 minutes before the first token is signed with it, and retains the replaced key until its tokens have expired. Operators of a SPIRE OIDC discovery provider, or of an Okta custom authorization server with a configured rotation schedule, should check the same thing.